**Who can get a copy of their own Claude data**

Someone who wants a downloadable copy of their Claude conversations first needs to know which kind of plan they have. An individual on Free, Pro, Max, or Ultra can request one directly. A member of a Team or Enterprise organization has to wait until an Owner or Primary Owner enables it, while a Primary Owner exports the data of the entire organization instead. The feature in question is Claude's data export.